**Timeline: following `async_tools` through a week of nightly runs**

This walkthrough tracks a Claude Managed Agents scheduled deployment, which starts a session for each run. The `async_tools` field decides whether the agent can keep working while its tool calls run.

**Monday.** The deployment exists with async tools off, so that night's session has them off too. A developer also creates a test session by hand and leaves the field out. The API treats the omission as `{"type": "disabled"}`. Sending `null` in that session create would have produced a 400 instead.

**Tuesday.** The developer updates the deployment with `{"type": "enabled"}`. Deployments accept the field on update as well as on create. Turning it on triggers the model check used for session creation. That check looks at the agent's model after overrides and at the model of every predefined agent the agent lists, including any that a session never starts. The advisor's model is exempt. The check passes.

**Tuesday night.** The next run's session copies the new value. Monday's session is unaffected, because a change applies from the next run.

**Thursday.** A colleague points the deployment at another agent. Async tools are on, so the model check runs again for that change.

**Friday.** A reporting service picks up sessions from the whole week, none of which it created. Instead of assuming a value, it reads `async_tools` from each session response, where the field is included. One exception matters if the service is ever aimed at a self-hosted Claude Managed Agents server: that server omits the field, and the Java, C# and PHP SDKs throw an error when code reads it there.